`private_key_jwt` is the keyless client authentication method for an Okta service app used with Claude API Workload Identity Federation. Okta labels it **Public key / Private key**. After selecting it, register the workload's public JWK (JSON Web Key) on the application. The workload then authenticates to Okta with no shared secret stored. A client secret is the alternative, provided the environment can store one securely.